An interior design studio wants clients to meet their designer by video in the studio's own iPhone app, under the studio's branding. The developer, Tomás, knows clients will walk between rooms and out to the street mid-call, so their connection will change.

The Zoom plugin, a partner-built Claude plugin in Anthropic's knowledge-work-plugins repository, covers this in its iOS Video SDK scenarios under the name "concierge mobile sessions". It describes them as branded iOS consultation rooms with role-based controls, meaning that what a participant can do depends on the role they hold. It also calls for a tight user experience around reconnect and network transitions.

For Tomás, that gives two pieces of work: deciding which controls the designer has and which the client has, and designing what people see when the network changes or the session reconnects.